**Leaving a long agent job running overnight**

Rosa runs a two-person translation agency and has built an agent through Anthropic's API to work through a backlog of documents. She would like to start it on Friday evening and go home, but she doesn't want to find a bill of unknown size on Monday.

Anthropic addressed this on August 7, 2026, when it announced session spend limits in Claude Managed Agents, an API feature. A developer can now leave a Managed Agents session running without an open-ended bill. Rosa does it by setting a budget on the session. The budget is a hard cap on spend at list rates, and its amount is given in cents, so "500" means $5. A session that reaches the cap pauses instead of starting new model requests.